**`await next(e)` inside a `tool.check` hook**

In a Claude Code mod, `next` is the hook argument that calls the next handler for the event `e`. Inside a `tool.check` hook, which runs when Claude Code decides whether a tool call may run, `await next(e)` resolves to Claude Code's own decision. The value is an object whose `decision` field holds `allow`, `ask`, or `deny`. The user sees no permission prompt while `next(e)` runs.

```javascript
const decided = await next(e)
// decided.decision is 'allow', 'ask', or 'deny'
```